100,000 requests or 256 MB: those are the ceilings on what one asynchronous submission to Claude can carry. Consider 40,000 long prompts that add up to 300 MB. The count is within bounds, but the size is over, so the work has to be divided into more than one submission. These per-batch limits belong to the Message Batches API, which processes Messages API requests asynchronously through `POST /v1/messages/batches`.